**Signing in to Claude Code from WSL2, SSH or a container**

In WSL2, over SSH or inside a container, the browser's callback during sign-in may be unable to reach localhost. Claude Code gained a way around this on May 1, 2026, in release 2.1.126: the user could paste the OAuth code directly into the terminal instead of depending on the callback. The command that began accepting the pasted code is `claude auth login`.